**The plugin's session name never appeared**

Leila built a Claude Code plugin for her support-engineering team. At launch it is supposed to name the session and supply an opening message. A colleague tried it in a session where the plugin was still installing at launch, and neither the name nor the message showed up.

The cause is timing. The plugin uses a SessionStart hook, which runs when a session starts or resumes, and that hook returns `sessionTitle` for the name and `initialUserMessage` for the first user message. Claude Code ignores both fields when they come from a plugin that finishes installing after the SessionStart hooks have already run.

The fix is to install the plugin before starting the session. Leila adds that order to her team's setup notes. She also notes that `initialUserMessage` is for `-p` non-interactive runs and for Agent SDK, VS Code extension, and cloud sessions.